**Finding out which tool calls were refused**

An internal tools engineer named Mei hears that her TypeScript Agent SDK agent sometimes fails to carry out an action. She suspects refused tool calls and wants a log of what was attempted and why it was turned down.

She can register a callback for the `PermissionDenied` hook event. Its input type, `PermissionDeniedHookInput`, has `hook_event_name: "PermissionDenied"` and carries `tool_name`, `tool_input`, `tool_use_id` and a `reason` string. It also has an optional `mcp_server` field of type `McpServerProvenance`. That field is present when the tool comes from an MCP (Model Context Protocol) server, and it requires Agent SDK v0.3.274 or later.

```typescript
function logDenial(input: HookInput) {
  if (input.hook_event_name !== "PermissionDenied") return;
  const origin = input.mcp_server ? "MCP tool" : "tool";
  console.log(`${origin} ${input.tool_name} denied: ${input.reason}`);
}
```

On an SDK release before v0.3.274, Mei cannot use `mcp_server` to tell MCP tools apart.